**A memory's `id`**

The `id` field on items from `anthropic_beta_bedrock_memories`, the Anthropic Terraform provider's data source for listing a memory store, is the unique ID of a memory and has the form `mem_...`. It stays the same when the memory's path changes. This is the ID to pass in order to retrieve, update or delete the memory.